# Worked example: counting tokens and cost in Claude Code 2.1.247 and 2.1.248

A developer upgrading Claude Code to 2.1.248 wants to know which recent changes affect token use, and goes through four of them.

**Step 1: the Workflow tool's description.** This description is part of the prompt. Version 2.1.248 reduced it from 5.7k tokens to about 1k tokens, a difference of roughly 4.7k. The script-writing reference that it used to hold moved into a bundled skill named `workflow-authoring`.

**Step 2: the auto-compact point.** The developer uses Sonnet 5 on the 1M window. Version 2.1.247 changed Sonnet 5's default auto-compact window to its full 1M context, so such sessions auto-compact at about 967K tokens instead of about 934K. That is roughly 33K tokens later.

**Step 3: an agent's cache lifetime.** Version 2.1.248 added `experimental.cacheTtl` to agent frontmatter. It sets a prompt cache TTL (time to live) for one agent and takes `"5m"` or `"1h"`. The developer first checks whether a subagent TTL setting is configured, because the frontmatter value is used only when none is.

**Step 4: the project's own API spend.** The project calls the Claude API, so the developer runs a command added in 2.1.247:

```
/claude-api cost-optimize
```

It profiles an existing project's Claude API spend, then works through five cost levers, one measured change at a time: caching, token hygiene, batch, effort and model choice. In the same release, the `/claude-api` skill gained Admin API coverage, including rate limit reports, API keys and workspaces.